The 30 MB limit on custom Skill uploads in the Claude API applies to the total of everything in the bundle, which is the directory holding `SKILL.md` and its supporting scripts or resources. The total has to stay under that figure, and it is measured uncompressed. Uploading the Agent Skill as a zip archive is allowed, but compression earns no extra space.